Whether Claude is called through Microsoft Foundry, Claude Platform on AWS, or the Claude API directly, output defined by a JSON schema is available with stable status. The same holds on Amazon Bedrock, bedrock-runtime included, and on Claude Models on Google Cloud, whether Google manages the deployment or Anthropic does. The feature that provides this on all of them is structured outputs.